A conversation running at low effort may need high effort when a hard problem arrives. Editing the request's top-level `output_config.effort` would do it but invalidates cached messages. On the Claude API's 5.5 models with adaptive thinking, adding an empty system message keeps the prompt cache intact, as in this Python example:

```python
history.append({"role": "system", "content": [], "output_config": {"effort": "high"}})
extra = {"betas": ["mid-conversation-output-config-2026-07-01"], "output_config": {"effort": "low"}}
```

Here `history` is the message list and `extra` holds further request arguments. Two setups can't use it: Haiku 5.5 with thinking off, and Sonnet 5.5 with `between_tools`. This beta technique is per-turn, or per-message, effort.